Two senior developers left within a month, and the head of an engineering department is worried about who might go next and how the rest of the team feels. She wants to know whether a tool connected to Claude can speak to those concerns. According to its listing in the Claude marketplace, the Visier integration gives insights in four areas: work performance, employee satisfaction, attrition predictions, and retention of key team members. Her worry about future departures falls under attrition predictions and retention of key team members, while her question about morale falls under employee satisfaction. The insights come from asking Vee questions about the people and work data her company holds in Visier, and the listing notes that a Vee subscription is required.